**Q: Granted `ListMemoryStores` on Claude Platform on AWS, but I also need to list the memories inside a store. Same permission or a different one?**

A different one. The AWS IAM action `aws-external-anthropic:ListMemoryStores` authorizes a single route, `GET /v1/memory_stores`, which lists the stores themselves. Reads that target one particular store map to `aws-external-anthropic:GetMemoryStore`, even when the call returns a list:

```text
GET /v1/memory_stores/{id}
GET /v1/memory_stores/{id}/memories
GET /v1/memory_stores/{id}/memories/{id}
GET /v1/memory_stores/{id}/memory_versions
GET /v1/memory_stores/{id}/memory_versions/{id}
```

A tool that enumerates stores and then opens each one needs both actions. Keep in mind that `GetMemoryStore` is one grant for store metadata, all memories and version history.